**Four steps to a custom video effect in Zoom's web SDK**

Building a custom effect for the Zoom Video SDK for Web begins with a video processor worker and ends with output to an `OffscreenCanvas`. Between those two steps, the developer writes a subclass and gives it a `processFrame()` method that modifies each frame. The class being extended is `VideoProcessor`, as described in the partner-built Zoom plugin's Video SDK Web reference (anthropics/knowledge-work-plugins), whose example worker file is named `video-processor-worker.js`.

```javascript
class MyVideoProcessor extends VideoProcessor {
  processFrame(input, output) {
    const ctx = output.getContext('2d');
    ctx.drawImage(input, 0, 0);
    return true;
  }
}
```